While setting up an agent that inspects data-pipeline code for a weather app, a developer wonders whether the model will reason before acting, and considers adding extra setup to switch reasoning on. On Claude Managed Agents, that step is unnecessary: the platform's default for thinking is on, with the model choosing when to think.

Anthropic ran its internal defect-search benchmark on Claude Managed Agents this way. Claude Haiku 5.5, Claude Sonnet 5.5, Claude Opus 5.5, Claude Fable 5.1 and Claude Fable 5.2 all ran with thinking at the platform default, whether working alone or in orchestrator setups with subagents. The developer can leave thinking at its default to get the same arrangement. The scores and costs from that benchmark, such as mean F1 0.827 at $200 per run for Claude Opus 5.5 alone at `medium` effort, were measured with thinking on.